A recipe app's backend reads its Claude model name from a config file and never says how much work the model should do. The developer is about to swap models and assumes speed and cost behavior will carry over. That is a risky assumption, because the default effort level differs by model, and a Messages API request with no value gets the chosen model's default. Effort controls how many tokens Claude spends on a response, and the best practice is to state it explicitly. The right starting level also depends on the model and the workload, so it deserves a deliberate choice at each swap. In Python:

```python
import anthropic

client = anthropic.Anthropic()
response = client.messages.create(
    model="claude-opus-5-6",
    max_tokens=4096,
    messages=[{"role": "user", "content": "Scale this soup recipe from 4 to 10 servings."}],
    output_config={"effort": "medium"},
)
```